To view a PDF from the web in Anthropic's PDF Viewer plugin, a user gives either an arXiv link or a direct HTTPS URL; in the direct-URL case the PDF link has to be used rather than a landing page. A PDF stored locally can be named by its path or dragged and dropped into the working directory. These three kinds of input are the supported sources of the `/pdf-viewer:open` command in the anthropics/knowledge-work-plugins repository.